**Adding more users to Claude for Microsoft 365 after deployment**

Changing who receives the Claude for Microsoft 365 add-in needs no redeployment, so the first assignment in the Microsoft 365 Admin Center doesn't have to cover everyone. When an admin extends it, any enterprise application that requires assignment also needs the added users assigned to it. Because assignment stays adjustable, the recommended order is to confirm functionality with a limited set of users before going wider, which means starting with a pilot group.